Diana Petrov, a finance analyst, has sales figures scattered across a parquet file on her laptop, a folder in S3 and a Postgres database. She wants to answer a few aggregate questions with plain SQL and avoid building an import pipeline first. The chdb-sql skill, part of the ClickHouse Best Practices plugin in Claude's marketplace, is described for users who want to run SQL, especially analytical SQL, against such places. Its description covers local files in parquet, csv or json, URLs, S3 paths, and remote databases including Postgres, MySQL, MongoDB, ClickHouse Cloud, Iceberg and Delta Lake. All three of Diana's locations fall within that list: the laptop file is a local parquet file, the folder is an S3 path, and Postgres is one of the named databases.